**Q: Best value for reading charts on a budget: Claude Opus 5.5, Opus 5, or Fable 5.1?**

With all three at `low` effort, Claude Opus 5.5 led on both score and price in Anthropic's runs of the Chartography chart-reading benchmark on Claude Managed Agents:

| Model at `low` | Score | Cost per chart |
| --- | --- | --- |
| Claude Opus 5.5 | 68.7 | about $0.03 USD |
| Claude Fable 5.1 | 62.5 | $0.15 USD |
| Claude Opus 5 | 49 | $0.16 USD |

If accuracy matters more, Claude Fable 5.1 alone at its default effort, `high`, averaged 80.0 over three runs (82, 79 and 79). Scores on this benchmark varied by up to 10 points between runs.